**A teammate says Claude Sonnet 5 as an advisor returns text we can read, but Claude Sonnet 5.5 doesn't. Is that right?**

Your teammate is correct. With the advisor tool (beta, Messages API), a faster executor model consults an advisor model, and the choice of advisor decides the format of a successful result.

Five advisors return plaintext: Claude Sonnet 5, Claude Sonnet 4.6, Claude Opus 4.8, Claude Opus 4.7 and Claude Opus 4.6. For these, the `advisor_tool_result` block has `content.type` set to `advisor_result`, and the advice sits in `text`.

Any advisor outside that list, Claude Sonnet 5.5 included, returns encrypted advice. Its `content.type` is `advisor_redacted_result`, and the payload is in `encrypted_content`. The advisor must also form a valid pair with your executor.